For her weekly digest, a science editor named Ngozi wants a browser agent to pull the wording of long articles and product manuals so that she can work from the text itself.

The browser toolset in the Claude Messages API offers `get_page_text` for this. The action returns the page's visible text content as plain text and prioritizes article content. It is suited to articles, documentation and other text-heavy pages, which describes what Ngozi reads.

Its input type, `BrowserGetPageTextInput`, has only one field, the optional `tab_id`. That field names the tab to act on and defaults to the active tab when omitted, so the input for reading the active tab can be empty:

```json
{}
```

The call appears as a `BrowserGetPageTextToolUseBlock` with `name: "get_page_text"` and `toolset_name: "browser"`.